**Worked Example: One Gene, Several Databases in Claude Science**

Suppose a biologist using Anthropic's Claude Science app wants to characterize a gene, and has only its symbol. The app ships a library of pre-built Python skills that, if enabled, let Claude access certain major open scientific databases. The biologist asks in plain language; Claude writes the query, executes it against the source of record, and returns results with provenance.

With the relevant skills enabled, the analysis could proceed like this.

*Basic record.* The `gene-database` skill draws on NCBI Gene / Datasets. It looks up a gene by symbol or ID and covers RefSeqs, GO terms, genomic location, associated phenotypes, and batch retrieval.

*Identifiers and annotation.* The `biothings-database` skill uses BioThings.io (MyGene, MyVariant, MyChem, MyDisease) to resolve identifiers across databases, or to pull aggregated annotation for a gene, variant, compound, or disease in one call.

*Expression.* `cellxgene-census` filters the 125M+ cells of CZ CELLxGENE Census by type, tissue, or disease and pulls expression matrices into scanpy or PyTorch. For mouse immune cell populations, `immgen-database` checks the gene's expression in ImmGen. For mouse and human brain regions, `allen-brain-database` queries gene expression, connectivity, or spatial transcriptomics in the Allen Brain Atlas.

These steps fit in one analysis because the skills run code rather than retrieve documents, so Claude can chain them. Anthropic's own illustration pulls a gene's variants from one database, cross-references drug interactions in another, and checks expression across cell types in a third.

A computational colleague who wants to review the work can do so, since each skill is open source. Teams can inspect the query logic, pin versions, or extend a skill with their organization's own filters and output formats.